**Decision guide: does the `owid` skill fit the task?**

The `owid` skill is the only skill included in the Our World in Data plugin, which is listed in the Claude marketplace at claude.com/marketplace/plugins/our-world-in-data. The questions below match common needs against what the marketplace listing says the skill can do.

*Is the goal to find something that Our World in Data has already published?* That fits. The skill searches three kinds of published material: charts, explorers and articles.

*Are the numbers needed, and not only the finished chart?* Fetching is part of the skill's description. It retrieves both the data and the metadata that sit behind the published charts, explorers and articles.

*Should a chart appear inside another piece of work?* Embedding charts is one of the listed abilities of `owid`.

*Does the work need attribution?* The skill cites the original sources, so citation is covered alongside search, retrieval and embedding.

*Is there no API key at hand?* None is needed. The listing for the Our World in Data plugin states "No API key."

A task that combines several of these needs still calls for the same single skill. A writer who wants to locate a published chart, pull its underlying data, embed the chart and credit the original sources would find all four steps in the description of `owid`. The plugin's marketplace page carries an "Add to Claude" link.